**Getting a task to an agent whose tools run on your own machines**

Handing work to a self-hosted sandbox, where tool calls execute on infrastructure you control, takes two calls in Claude Managed Agents (beta). First make a session that pairs your agent's ID with the self-hosted environment's ID. Next post the instruction to that session as a text block inside a `user.message` event. The Python SDK methods are `client.beta.sessions.create` and `client.beta.sessions.events.send`:

```python
client = anthropic.Anthropic()

session = client.beta.sessions.create(agent=agent_id, environment_id=environment_id)

client.beta.sessions.events.send(
    session.id,
    events=[
        {
            "type": "user.message",
            "content": [
                {
                    "type": "text",
                    "text": 'Write the output of "uname -a" to hello.txt in your working directory.',
                },
            ],
        },
    ],
)
```